**Q: i use claude for free, is there any support at all or is that paid only?**

Free Claude users do get support. You have access to all help documentation and to Fin, Anthropic's AI support bot. You can also get account deletion support in cases where self-serve deletion is unavailable.

To reach it, log in to your Claude.ai account and click your initials or name in the lower left corner. Select "Help," then "Get help." The support messenger lets you search help resources or chat with Fin. Further assistance from the human Product Support team is part of what Pro, Max and Ultra subscribers, Team and Enterprise plan owners, and Console Admins receive.